Yesterday the Down arrow stepped from button to button in a data analyst's query list. Today the list has sixty entries, and the same key scrolls. The list is drawn by a Claude Code mod, a plugin that draws its own interface, and nothing is broken.

While a mod's pane or band has keyboard focus, Up and Down depend on how much is drawn. They move between controls while the drawing fits. Once the pane or band has more rows than it can show, they scroll it, and Page Up, Page Down, Home, and End scroll it too. Tab still moves to the next control, so she can use it to reach a button.

Text fields differ. In an `Input` in the terminal, Up and Down move between the field's rows, and from its first or last row they move to the control before or after it.